`invalid_client` is the error that a failed client assertion produces, and in signing in with Claude (Beta Service) a refresh can also return it for a second reason: the **Offline access** setting on the app's **Permissions** tab might be off. Check that setting when the error appears on a refresh. If it is off, turn it on again, and the refresh tokens that were still valid resume working.